A sales enablement trainer is building a short session on when reps should reach for a new research tool, and she wants concrete occasions instead of a feature list. Draup's listing for Draup for Sales, its account intelligence plugin in the Claude marketplace, names five typical uses. The first is preparing for a meeting in minutes. The second is finding the right decision makers. The third is spotting why-now triggers, the events that make outreach timely. The fourth is mapping incumbents before a displacement play, that is, learning which vendors are in place before trying to replace one. The fifth is prioritizing a territory. She can give each use its own exercise, with reps asking about an account or an industry.